**Bringing your own tools or image to Claude Code cloud sessions**

A team that already maintains its own container image can use it in an Anthropic-hosted Claude Code cloud environment by running it next to Claude through `docker compose`. A team that only lacks a few toolchains or CLI tools can add them with the environment's setup script, which layers installs over what Anthropic provides. Neither route swaps out the underlying image: full replacement of the base image isn't possible in an Anthropic-hosted environment.